**roadmap-update: Move timeline**

"Move timeline" is the operation for shifting item dates in the roadmap-update skill of Anthropic's Product Management plugin. It gives Claude three instructions. Ask why the dates are moving, with scope change, dependency slip and resource constraint as the listed reasons. Identify downstream impacts on dependent items. Flag any items that move past hard deadlines.